**What developers can and cannot change under Claude Code managed settings**

A developer can add entries to an administrator's list from user or project settings, yet cannot take managed entries away, because Claude Code merges array settings like `permissions.deny` and `permissions.allow` across layers. Some settings allow no such additions: when an organization manages `modelPicker`, `availableModels`, or `fallbackModel`, its value overrides lower layers outright. The general rule behind both behaviors is managed settings precedence, under which organization values outrank user and project values apart from a few security-sensitive exceptions.